After someone edits the model setting, a podcast show-notes tool that looks up guests on the web stops working. No reply from Claude arrives at all, only a rejection, and the browser never moves.

The tool uses the browser use toolset of the Claude Messages API, declared like this:

```json
{ "type": "browser_toolset_20260801" }
```

The API checks the request up front. It validates this entry, plus every member `tool_use` block (a browser call from Claude) and `tool_result` block (the application's answer) anywhere in the conversation. If one is malformed, or the `model` doesn't support `browser_toolset_20260801`, it returns an `invalid_request_error` before Claude runs.

The first thing to verify here is the model. Supported ones include `claude-opus-5`, `claude-sonnet-5`, `claude-haiku-5-5` and `claude-opus-4-8`. If the model is supported, inspect the toolset entry and the earlier turns, since old blocks are validated too.